**Why an MCP client can query a task as soon as it gets the ID**

A client holding a fresh `taskId` has no need to poll speculatively to see whether the task exists yet. The server was required to hold back its response until a `tasks/get` for that ID would resolve, and to wait for consistency if its environment is eventually consistent. This durable-creation requirement, stated at MUST level, applies to `CreateTaskResult`, the response that announces asynchronous processing. It is part of the Model Context Protocol (MCP) Tasks Extension proposal SEP-2663 (created 2026-04-27, Final), which does not track later protocol changes.